**Making pending External Storage available in the Claude API**

An organization whose External Storage (a bucket in its own cloud account that receives inference data from Anthropic) is pending needs to have it verified before it becomes available. One request does both steps: a POST to `/v1/organizations/external_storage/{external_storage_id}/activate`, with the storage's ID filled into the path. This beta endpoint of the Claude API is named Activate External Storage. If the storage has already reached the available, active or draining state, the same request skips verification and hands the storage back as it was.